**Q: Which version and beta headers go with the Claude Tag call that lists a Bundle's credentials?**

The List Bundle Credentials endpoint in the Claude API accepts two such headers, and both are marked optional. `anthropic-version` is a string, and `anthropic-beta` is an array of `AnthropicBeta` values. The endpoint is in beta, and Anthropic's example request to `GET /v1/organizations/claude_tag/bundles/{bundle_id}/credentials` sends both headers with these values:

```
anthropic-version: 2026-10-21
anthropic-beta: experimental-claude-tag-2026-10-21
```

That same example authenticates with a third header, `Authorization: Bearer $ANTHROPIC_API_KEY`, where the environment variable holds your API key.